The Questrade MCP server, listed in the Claude marketplace as a way to connect Claude to a Questrade brokerage account, offers four market data tools. Their names are `get_quotes`, `get_historical_data`, `get_option_chain` and `get_option_expiries`. Two of the four, `get_option_chain` and `get_option_expiries`, are named for options, while the remaining pair refer to quotes and historical data.